**How the `Markdown` element renders syntax in a Claude Code mod**

The `Markdown` element, which a Claude Code mod uses to draw formatted text in its interface, turns Markdown marks into styling. A heading draws in bold, and its `#` marks do not appear. Inline code draws in color, without its backticks. A quote draws in italics and has a bar on its left. This JavaScript call exercises all three:

```javascript
Markdown({
  text: '## Release notes\n\nThis build has one `flag`.\n\n> Quoted text',
})
```